`anthropic_federation_issuer`, `anthropic_federation_rule` and `anthropic_federation_rule_workspace` manage federation settings in Anthropic's beta Terraform provider, and they form one of four groups of organization resources. Workspaces are covered by `anthropic_workspace` and `anthropic_workspace_member`, service accounts by `anthropic_service_account` and `anthropic_workspace_service_account`, and external keys by `anthropic_external_key`. All of them need an organization-level credential. More types, along with the data sources, appear on the Terraform Registry.